**What decides who you can serve with EFS on Claude Platform**

Two planning questions arise when you offer Enterprise Frontier Safeguards (EFS) to your own customers: which of these end customers the offering may serve, and what number of user profiles it takes. Consider a coding assistant, where people ask for anything and receive Claude's code, and a fraud check, where purchasers see "approved" or "declined." With EFS on Claude Platform, the assistant could serve only eligible end customers, while the fraud check could serve others too. Both answers follow from whether the offering is classified as promptable, like the assistant, or non-promptable, like the fraud check, since EFS rules differ between the two.